Adding the `sha256` of a plugin's archive to marketplace.json is one of the fixes for a design system plugin that fails to show up in Claude Desktop on third-party (3P). The same value is needed, together with `manifestSha256` in the marketplace's entry, to serve design systems from a web server other than the inference gateway or bootstrap server in Claude Desktop 6.6395.0 or later. The sign that the archive's `sha256` is the thing to add is the word `unverified` logged for the plugin in `main.log`.